**Q: I'm building what I hoped would be a live dashboard on Claude's project analytics. Today's date errors out, and last Tuesday's numbers shifted a little when I re-pulled them. What's going on?**

Both behaviors are expected, since this data isn't real-time. Get Project Usage (`GET /v1/organizations/analytics/projects`, a beta Claude API endpoint for Claude Enterprise organizations with a `read:analytics` key) typically has data available with a 1-day lag. The lag varies by query, and the error you get for a too-recent date names the latest available day, so you can read it from there. Figures may also be revised by a few percent over the following days. If you store results, re-fetch recent days instead of treating the first pull as final.